The style manual at Gwen's publishing house runs to about 30,000 words. She is an editor adding it to a skill for Claude and asks how to point Claude toward the rule on hyphens inside a file that long.

The skill-creator guide in the plugin-dev plugin (anthropics/claude-plugins-official) covers this as a best practice for the `references/` directory, the folder of documentation that a skill loads into context as needed. When reference files are large, meaning more than 10k words, the guide recommends including grep search patterns in `SKILL.md`, the skill's required instruction file. A grep pattern is a text pattern used to search a file for matching lines.

Gwen's manual is well over the threshold. Following the guide, she stores it under `references/` and lists search patterns for its main topics in `SKILL.md`.